Nothing needs to be switched back on when a key problem ends: the endpoints stayed enabled, and deliveries pick up again once Anthropic can use the key. What you do need is a catch-up pass, such as validating your keys and checking your buckets, because undelivered events were dropped for good. No such recovery exists if you deleted the key in your key management service; failures then persist and no new endpoint can be created. This describes Claude API organization webhooks (beta) under a customer-managed encryption key on the default workspace.